Analytics chat queries on Claude's Enterprise plan can take up to two minutes for large organizations. Sometimes a query times out or shows raw data instead of a chart. If one fails repeatedly, try a shorter date range, or contact support and include a screenshot of the result.